**Events that show a grant works with its vault and fails without it**

Seeing `no credential is stored` in a `session.error` event is the expected result when a self-hosted Claude Managed Agents session, started with no vault, asks for a tool on a grant-protected MCP server. Just before that, the same request should succeed in a session given only the `wag` credential's vault: after any pending tool call is confirmed, an `agent.mcp_tool_result` event carries the tool's answer. Together these open the ordered test sequence for workload authorization grants, a beta feature.